429 Too Many Requests from the Compliance API is retryable after a wait. The `retry-after` value gives the length of that wait in seconds. Pause for that long, then send the request again. If the request is part of a paginated read, do not advance your cursor, the marker of your position in the results; the retry uses the same one.